How can you tell that a cluster is talking to Anthropic again after a credential swap? A developer at a bike-sharing service has been asking Claude for dock availability every minute and guessing from the replies.

Her service runs a Claude Enterprise MCP tunnel installed with Helm, so the pods themselves give the answer: on Helm, a Ready pod is connected to Anthropic. After she deploys a new connect token, the credential that replaces a leaked and revoked one, she applies the change and waits for two conditions. No old pod may be left, and each new pod must be Ready. One Ready pod beside a lingering old one does not meet the test. The same wait applies whether she stores the token herself and switches Secrets, or a secrets tool writes it and she changes `tunnel.tokenVersion`.